Multi-turn applications need to know two things after another model has stepped in for a refused Claude request: what the returned message contains, and what to include when sending the next turn. Both are documented for server-side fallback, the Claude API beta turned on with `fallbacks`, and the response contents are covered whether the call streams or not. One continuity limit applies with preserved thinking: a fallback model answers without any thinking blocks that it cannot read.